**Q: Our orchestration service is written in Go. Is the `ant` CLI the only thing that can pull self-hosted Managed Agents sessions off the queue?**

No. The Go SDK has a poller, `environments.NewWorkPoller()`, that takes the place of `ant beta:worker poll --on-work`. Its counterparts are `work.poller()` in the Python SDK and `new WorkPoller()` in the TypeScript SDK. Claude Managed Agents is in beta (header `managed-agents-2026-04-01`).

The poller watches the environment's work queue and hands your code each session it claims. Starting the sandbox is left to you. Since your code now sits between the claim and the worker, you also forward each item's secret (`Secret` in Go) to the sandbox for that session, and you keep the environment key outside it.